Twice a year, a coworking chain's developer swaps out the credentials behind its room-booking assistant. For the tunnel that links the booking MCP server to Claude, her draft plan is to tear everything down and build a new tunnel, only to get a fresh token.

MCP tunnels on Claude Platform (research preview) can rotate the tunnel token in place. The `setup init` command has a `--token-version` flag, a change-detection string with no default. When `setup init` is re-run with a new value, it triggers token rotation. Both the Helm chart and the Compose example pass `1` as the initial value, so changing it to `2` is enough:

```bash
docker compose run --rm setup init \
  --api-url "$API_URL" \
  --output dir:/path \
  --token-version 2
```

Because a tunnel ID already stored in the output is reused on re-runs, the same tunnel stays attached.